**Decision guide for a helper in Clinical Trial Forecast**

In the Clinical Trial Forecast skill, part of the anthropics/life-sciences repository, separate sub-agents called helpers do each step of estimating whether a registered clinical trial will meet its goal. A helper's prompt sometimes describes files differently from how a run arranges them. The cases below show what to do in three such situations.

**The prompt mentions an "intake".**
Look for `intake/notes/background.md`. In this skill's runs, that file is what "intake" refers to, on the condition that the person who asked for the forecast supplied background.

**A checklist worker group's answer needs to be saved.**
The Trial cards phase builds a fact card for each key trial from a 24-item checklist, and worker groups answer it. Each group's answer goes into `analyses/<NCT>/groups.json`, with `<NCT>` standing for the trial's NCT id; the brief for the card step has the details. The files `analyses/<NCT>/items/*.json` and `groups/*.md` come afterwards, and the tools write them.

**The file `topics/<section>/SECTION.md` cannot be found.**
Expect it to be missing. This file is not written in runs of the skill. The integrator prompt allows for that outcome itself, stating that the file "may not exist".

The three cases differ in kind. The first file depends on what the person provided, the second is filled during the card step and followed by files the tools write, and the third is not written in this skill's runs.